**I've been staring at my agent's stream for several minutes and nothing seems to be happening. Has it hung?**

It may not have. For Claude Managed Agents, the launch-your-agent skill's troubleshooting list gives two explanations for a stream that looks hung. One is that you forgot curl's `-N` flag. The other is that the run is simply long, and the skill calls 8–10 minutes normal. A wait of several minutes therefore falls within what it expects. Check your curl command for `-N` first. Rather than judging progress by watching the stream, the skill advises polling `.status` instead.